Unreconciled bank lines are what mark work still needing attention when a month is closed on one particular ledger in Anthropic's small-business plugin. On that ledger the register consists of bills, invoices and the bank queue, a shape specific to it. The ledger is Xero, which the plugin's `month-end-prep` skill counts as a ledger of record. Both the register definition and the unreconciled-line signal are set out in the skill's `reference/xero-reconcile.md` file.